"Introduction to Claude Skills," "Claude Skills for financial applications," and "Building custom Skills for Claude" are three Claude Cookbook recipes by Alex Notov, all dated October 2025 and tagged Skills. The introduction uses Claude's Excel, PowerPoint, and PDF skills to create documents, analyze data, and automate workflows. The financial recipe applies the same skills to financial dashboards and portfolio analytics. The third shows how to create, deploy, and manage custom skills that extend Claude with specialized organizational workflows.